"Auth failed" is an error that the Zoom Video SDK Linux session-join example lists among its common issues. That example comes from the partner-built Zoom plugin in Anthropic's knowledge-work-plugins repository, and its solution is to check `SDK_KEY` and `SDK_SECRET` in JWT generation. These are the SDK credentials from which the bot's JWT token is made, and the example's Python script sets them with placeholder values that stand in for real ones:

```python
SDK_KEY = "YOUR_SDK_KEY"
SDK_SECRET = "YOUR_SDK_SECRET"
```